Giving a Claude Managed Agents (beta) agent an MCP server under `limited` networking is best done one host at a time: enter the host of each server you operate or trust in `allowed_hosts`. The tradeoff is that every listed host becomes reachable by sandbox code as well. A separate switch exists that exposes no host to the sandbox, because the MCP connection is made from Anthropic's servers, yet the recommendation is to keep it at its default of off. It is named `allow_mcp_servers` (Java: `allowMcpServers`; PHP: `allowMCPServers`; C#: `AllowMcpServers`; Go: `AllowMCPServers`).